A spreadsheet assistant has two kinds of rarely used tools: a pivot-table helper that exists from launch, and plugin tools that users install while a chat is underway. The developer wants both kinds held back until needed and is unsure where each should be declared.

On the Claude API, the answer depends on when the tool is known. The pivot-table helper is known at the first request, so it belongs in `tools` with `defer_loading: true`, and it is shown later by reference. A plugin installed mid-chat is defined by value under the beta `inline-tools-2026-09-15`, through a `tool_addition` block in an appended `role: "system"` message. Such a tool can be deferred too, with the flag inside `definition`. The block's `tool` value in JSON:

```json
{
  "type": "tool_definition",
  "definition": {
    "name": "currency_plugin",
    "description": "Convert currency amounts.",
    "input_schema": {"type": "object", "properties": {}},
    "defer_loading": true
  }
}
```